An engineer maintaining a contract-summary tool is drafting a lookup table that converts old reasoning token allowances into new settings. The Python code on Claude Opus 4.6 passes `thinking={"type": "enabled", "budget_tokens": 10000}`, and the engineer wants the equivalent of 10000 on Claude Opus 5.6.

Testing replaces the table. Claude Opus 5.6 rejects thinking budgets with a 400 error and uses adaptive thinking plus an effort level, which controls how much it thinks. With the Python SDK:

```python
client.messages.create(
    model="claude-opus-5-6",
    max_tokens=16000,
    thinking={"type": "adaptive"},
    output_config={"effort": "medium"},  # or "max", "xhigh", "high", "low"
    messages=[{"role": "user", "content": "..."}],
)
```

The recommended method is to begin at `medium` and try several levels on the product's own tasks, here real contracts, instead of translating a `budget_tokens` number into a level.